At a regional museum, a developer has built and hosted a small service that lets Claude look up items in the collection database. Ingrid, the Owner of the museum's Claude organization, wants staff to start using it and has no interest in a public listing or a review.

A custom connector fits. The service is an MCP server, the kind of server that gives Claude access to a product or data. A custom connector is an MCP server that a user or an organization Owner adds to Claude by entering its URL, with no review by Anthropic. Ingrid asks the developer for the server's URL and enters it as a custom connector. Skipping the directory does not put the museum on a different system, because custom connectors and directory connectors in Claude run on the same infrastructure.